**Q: My Windows Zoom Video SDK app keeps getting subscribe fail reason 6. I figure I have too many videos on screen and need to drop a few. Am I on the right track?**

No, reason 6 is about timing. The Windows rendering example in the Zoom plugin's Video SDK skill (anthropics/knowledge-work-plugins) names it TooFrequentCall, meaning that subscription calls are being made too frequently. The fix it gives is to add `Sleep(200)` between calls. Having too many subscriptions is a separate code, reason 3, HasSubscribeExceededLimit. In the `onVideoCanvasSubscribeFail` delegate callback, the example handles reason 6 with this `switch` case:

```cpp
case ZoomVideoSDKSubscribeFailReason_TooFrequentCall:
    std::cout << "Calling too frequently - add Sleep(200)" << std::endl;
    break;
```